Priya maintains a small open-source date-parsing library and wants contributors to see that an automated review ran even when it found nothing wrong. She uses the code-review plugin from the anthropics/claude-plugins-official repository and runs it on a pull request branch:

```bash
/code-review --comment
```

The `/code-review` command tells Claude that when no issues are found and the `--comment` argument is provided, it should post a summary comment on the pull request with `gh pr comment` in this format:

```markdown
## Code review

No issues found. Checked for bugs and CLAUDE.md compliance.
```

CLAUDE.md files are the repository's guideline files that the review audits against. Both conditions matter. Without `--comment`, the command reports only to the terminal and posts nothing to GitHub, so Priya must pass the flag for contributors to see the result.